The ported database utility finally compiles with no errors, and Aisha, the release manager, wants to launch the full test suite straight away. A colleague asks whether anyone has seen the new program start.

Step 5 (Run it) of the Claude Code Migration Kit puts two small checks first. It begins with hello world. After that comes the smallest end-to-end command that the binary supports. The kit gives its reason in five words: "Cheap proofs before expensive ones." Step 5 sits between Step 4, which repeats the build until it is clean, and Step 6, which matches the new code's behavior against the old. The kit lists no artifact for Step 5, so Aisha runs these smoke tests on her own binary before moving to the expensive proof.